**Do I have to add our organization admins and billing people to each new Claude Platform workspace by hand?**

Neither group needs adding. Those two organization roles are inherited into all workspaces. An organization admin automatically receives Workspace Admin access everywhere, which allows managing workspace settings and members. A member with the organization billing role automatically receives Workspace Billing access everywhere, which allows viewing workspace billing information. One consequence is worth knowing before you plan permissions: inheritance is the only route to Workspace Billing. You can't assign it manually in a single workspace, so a person who needs it must hold the organization billing role.